**`CLAUDE_CODE_SUBAGENT_MODEL` as a default in Claude Code**

`CLAUDE_CODE_SUBAGENT_MODEL` changed meaning in Claude Code 2.1.251 (August 28, 2026). It had overridden everything, and from this version it set the default subagent model instead. Two things took precedence over it: the `model:` value in an agent definition, and a model given explicitly for a particular spawn. Version 2.1.257 (September 1, 2026) later added `CLAUDE_CODE_SUBAGENT_MODEL_FORCE`, which applied the variable (or the main model) to every subagent and ignored both of those overrides.